**Q: Which config flag disables the session, agent, and environment ID headers that self-hosted Claude Managed Agents sends to the Claude API? And what do they reveal?**

There is no such flag. When the Claude API answers your server's model calls, no setting disables `anthropic-managed-agents-session-id`, `anthropic-managed-agents-agent-id`, or `anthropic-managed-agents-environment-id`. Anthropic can use them to attribute usage to a particular session, agent, or environment. The IDs contain neither names nor content, although each one encodes the time at which your server created it. If you've set `ANTHROPIC_BASE_URL` to a proxy or gateway, that proxy or gateway is where the headers are sent. With an inference provider other than the Claude API, they're never sent.